"If they're approved, show four checkmarks," said the spec for a ski-resort operations assistant's customer page. The developer was about to derive all four from one field.

With Enterprise Frontier Safeguards (EFS) on Claude Platform, that would sometimes display the wrong thing. The overall status, `programs.efs.status` (`Programs.Efs.Status` in C# and Go), can stay `active` while an individual feature becomes `inactive`. What the approval covers is reported in `programs.efs.features`, where `data_retention_exemption`, `cmek`, `storage`, and `human_review_exemption` each have their own `status` of `active` or `inactive`.

Each checkmark should come from its own feature entry. The page retrieves the customer's user profile with `GET /v1/user_profiles/{id}` and reads, for example, `programs.efs.features.storage.status` for the bucket row, separately from the overall status.